A DevOps engineer at a small analytics company has raw output from several vulnerability scans and would rather not write his own tooling to confirm, merge and rank it. The repo accompanying Anthropic's guide "Using LLMs to secure source code" includes skills for interactive workflows, and the guide recommends trying its `triage` skill at this stage.

The skill covers both verification, which confirms that a finding is exploitable, and triage, which assesses patching priority. It performs multi-vote verification for each finding, deduplicates findings across runs, and re-ranks them by derived exploitability. The guide describes its output as a short, ranked, owned list instead of a raw dump.